**What happens if the render script fails while Claude is making differentiated worksheets? Does it just paste the content into the chat instead?**

The k12-lesson-differentiation skill (anthropics/k12-teacher-skills, from Anthropic) handles two cases on its Word path. If `scripts/render_all.sh` errors, Claude is told to fix `differentiation.json`, the file the documents are rendered from, and rerun the script. According to the skill, the cause "is almost always malformed JSON". If file generation fails entirely, Claude is to say so clearly. The skill specifically rules out silently falling back to a chat-only delivery, so the teacher is told when the Word documents could not be produced.